Players in an online game's chat coin new slang weekly, and the developer of a moderation helper wonders whether Claude needs a dictionary update for words that did not exist last month. A second puzzle follows: if tiny pieces can spell anything, why not split all text into single characters?

Both answers lie in tokens, the smallest units of a language model, which can be words, subwords, characters, or bytes in the case of Unicode. Smaller tokens allow a model to handle uncommon or never-before-seen words, so fresh slang can still be encoded. Larger tokens are used when possible because they improve data efficiency during inference and pretraining. The tokenization method chosen can affect a model's performance, its vocabulary size, and its handling of out-of-vocabulary words.

Token counting, used with the intended Claude model, shows exactly how many tokens a slang-heavy message takes.